**`status`, `rating` and `state` each need a fallback**

`status` and `rating` in Claude Compliance API Security posture results can gain new values, so a client needs a rule for values it has never seen, and the attestation `state` needs one too. An unrecognized `status` is counted according to its `rating`. An unrecognized `rating` is read as not Passed. An unrecognized `state` means the attestation is treated as not in effect. None of the three should be read as good news by default.